**Provider API keys saved in Setup**

Provider API keys saved in Setup became encrypted in Claude Desktop v4.4212.0 (2026-10-29) for third-party (3P) deployments, on computers that have secure storage. Keys saved earlier are encrypted at the next launch. Versions below 4.29 cannot read the encrypted keys. The key has to be entered again after a rollback below 4.29, or after the app's data moves to another computer or account.